**Troubleshooting: which Anthropic package name belongs to which registry?**

**Symptom.** A developer adding a Claude API client copies the package name from another language's project and cannot find it, or is unsure whether the installed version is current.

**Cause.** Anthropic's client SDKs do not share one name. Three registries use the bare name `anthropic`, while others use a scoped name or a module path.

**Fix.** Match the language to its exact identifier.

- **Python:** `anthropic` on PyPI, latest `2.25.0`. You get both sync and async clients, plus Pydantic models.
- **Ruby:** `anthropic` on RubyGems, also at `2.25.0`. It comes with Sorbet types and streaming helpers.
- **Rust (beta):** `anthropic` on crates.io, latest `0.5.0`. The client is async, with typed requests and typed errors.
- **TypeScript:** `@anthropic-ai/sdk` on npm, latest `1.25.0`. Supported environments are Node.js, Deno, Bun, and the browser.
- **PHP:** `anthropic-ai/sdk` on Packagist, likewise `1.25.0`. Its style is value objects and the builder pattern.
- **Go:** `github.com/anthropics/anthropic-sdk-go/v2`, latest `2.27.0`. Include the `/v2` suffix in the path. This SDK uses functional options and context-based cancellation.

The TypeScript and PHP names are easy to confuse, since the only difference is the leading `@` on the npm package.

**Confirming the version.** Anthropic publishes the latest client SDK and `ant` CLI versions as JSON at `https://platform.claude.com/docs/sdk-versions.json`. Compare the version in your project with the one listed there for your language.